**I expected the cloud versions to trail behind on Skills**

*In my experience, features reach a vendor's own API first. So I'm guessing that Agent Skills inside Managed Agents are missing on Claude Platform on AWS and on Google Cloud. Right?*

Not in this case. Claude Platform on AWS and Claude Models on Google Cloud (Anthropic managed) have the same Agent Skills availability as the Claude API:

| API | Status | Models |
| --- | --- | --- |
| Messages API | Available | All models |
| Managed Agents | Available | All models |

That table holds for all three platforms. With the Messages API you list Skills in `container.skills` and include the code execution tool. With Managed Agents you use the agent's `skills` array or a GitHub repository mounted on the session.